"It just doesn't work" was all that Amara, a freelance bookkeeper, could tell the friend who had built her an invoice lookup tool for Claude Desktop. She did not know whether the tool never started, had a bad setting, crashed halfway, or returned a wrong answer.

The tool is a Model Context Protocol (MCP) server, and Claude Desktop's MCP logs cover each of those possibilities. They capture four kinds of information: server connection events, configuration issues, runtime errors, and message exchanges. Connection events help with the question of whether the server connected, configuration issues point to the settings, runtime errors show failures while running, and message exchanges show what passed between Claude Desktop and the server. Amara can find the `mcp*.log` files in `~/Library/Logs/Claude` on macOS, `%APPDATA%\Claude\logs` on Windows, or `~/.config/Claude/logs` on Linux.